Pointing code written for adaptive thinking at a Claude model that lacks it makes the Claude API request fail. Such a model has extended thinking alone, which can serve in the meantime but is deprecated, so plan a move to a model with adaptive thinking. The 400 `invalid_request_error` for this mismatch reads:

```text
adaptive thinking is not supported on this model
```